An agent's logic can live in a tool, in a skill, or in a subagent, and a builder has to decide which of the three fits. Code w/ Claude 2026 has a session on that decision, whose description opens by asking, "When does logic belong in a tool, a skill, or a subagent?" The session is titled "Tool, skill, or subagent? Decomposing an agent that outgrew its prompt".